**Green checkmarks on an aborted job**

A logistics company has an agent audit shipping manifests in stages. An operator asked the agent to stop midway, and the interface still put a green check on the stage that was cut short.

The check came from `workflow_run.phase_ended`. In Claude Managed Agents (beta), a phase is a named stage of a workflow run, which is an execution of the agent's program for running many agents. The end event fires when the workflow leaves a phase, and also when the run's end closes a phase that was still open. It doesn't say whether the phase's work completed.

What you can count on is closure: every phase that starts also ends, before the run's `workflow_run.status_ended`. Mark the stage "closed," then read `result` on that final event to learn how the run ended.